An answer from Claude Opus 5.6 that cuts off before it finishes, on a request with `thinking: {type: "adaptive"}`, may have run out of output room, since thinking tokens and visible text share one ceiling. A developer can give the request more space by increasing `max_tokens`, or ask for shallower thinking by choosing a lower `output_config.effort`. The signal that confirms this diagnosis in the Claude API response is `stop_reason: "max_tokens"`.